**Q: I've got several subagents I want to collapse into one loop. Does Anthropic's single-agent-loop-kit show what order to tackle them in?**

Yes. Anthropic's single-agent-loop-kit GitHub repository includes an example plan, `examples/support-desk/example-run/plan/PLAN.md`, written by an audit dated 2026-10-08 of a sample support desk for a made-up retailer. Its worklist opens with the ordering rule: "Merges first, then folds, then as-tool changes. Highest traffic first inside each group." A merge combines subagents that belong together, such as orders and shipping in that example. A fold moves a subagent's work into the main agent, and an as-tool change has the main agent call the subagent as a tool. Each change gets one line in the worklist.